Between deploys, team leads at an esports league edit Claude's Slack settings by hand, and the repository drifts from reality. The developer wants to lock manual editing but fears that a lock would also break her pipeline.

Claude Tag read-only mode fits this case. It doesn't block API requests, so calls to the Claude Tag API (beta, Claude Enterprise organizations only) keep working while the mode is on. An organization owner turns it on, so the developer has to ask one. The mode serves two purposes: it stops people from turning Claude on by hand once the organization limits Claude to approved channels, and it stops most manual changes between version-control sync runs. Because it covers most changes rather than all, each run of the league's pipeline should still compare stored values with the configuration.